**Q: I've worked with the channel-level Claude Tag settings already. What does reading a Slack workspace's settings give me, and what does a workspace inherit from?**

Get Slack Workspace in Anthropic's beta Organization API returns one Slack workspace together with its Claude Tag settings:

```
GET /v1/organizations/claude_tag/slack_workspaces/{id}
```

By default, `settings` contains what the workspace itself stores, and a null value means the setting is not set on the workspace and is inherited. The level above a workspace is the organization's Slack defaults. Passing `include_inherited=true` changes `settings` to show what applies in the workspace once those organization-wide Slack defaults are taken into account.